`Diff is too large for ultrareview` in Claude Code has two fixes. The first is to pass a base branch closer to your work, so the review covers only the diff against that branch:

```text
/code-review ultra develop
```

The second is to split the change into smaller branches and review each one. The files named in the message contribute the most changed lines, so move those to their own branch first.